When an organization has configured an MCP server, a Model Context Protocol server that extends Claude's capabilities, and needs Claude Code to understand how to use it, the place to explain it is CLAUDE.md. A sample entry for a Slack server, an example rather than a fixed rule, gives the allowed destination, intended uses, excluded uses and rate limit:

```markdown
### Slack MCP
- Posts to #dev-notifications channel only
- Use for deployment notifications and build failures
- Do not use for individual PR updates (those go through GitHub webhooks)
- Rate limited to 10 messages per hour
```

The recommendation and the sample come from Anthropic's November 25, 2025 guide "Using CLAUDE.md files: Customizing Claude Code for your codebase."